**Q: I just started the build in the knowledge-wiki quickstart. Should I sit here and watch it?**

No. In the knowledge-wiki quickstart (`managed-agents/knowledge-wiki` in the anthropics/claude-quickstarts repository), the whole wiki build is one long notebook cell called "Run the build". It prints each phase and each thread as it starts, so there is output to follow if you want it. The quickstart's setup skill, `skill.md`, is a set of instructions Claude follows when setting up or running the quickstart, and it tells Claude to advise you to kick the cell off and check back rather than watch it.